Omar runs a migration on a machine that has no Python installed. He needs a short summary for his weekly update and fears the final step will crash and spoil the run.

At the end of the code-modernization plugin's `modernize-transform` command, Claude reports four things: tests passing, cases executed, lines of legacy retired, and where the artifacts are. It then refreshes the report with this command, where `$system` is the name of the system being modernized:

```
python3 "${CLAUDE_PLUGIN_ROOT}/scripts/build_report.py" $system
```

The refresh is a convenience. If it fails or `python3` is missing, Claude says so in one line and carries on. Omar therefore still gets the four summary items for his update, along with a one-line notice that the report was not refreshed.